**Discovering claude.ai marketplaces you haven't added to Claude Code**

Marketplaces that claude.ai lists for your account, whether git-based or hosted, can be viewed before you add them. Two conditions apply: Claude Code v2.1.273 or later, and terminal sessions that sync plugins from your claude.ai account. Run the list command in text mode and look at the end of the output, under `From claude.ai:`. The `--json` flag won't show these names, since it reports only marketplaces that are configured.

```bash
claude plugin marketplace list
```